After filtering out poor spots, a bioinformatics consultant is left with every measured gene from a client's liver slide. She wants to know whether to narrow the gene list before fitting a spatial model, and by how much.

For resolVI, the scvi-tools method that learns spatially-aware representations from spatial data, the scvi-tools skill in Anthropic's bio-research plugin includes a step that selects highly variable genes (HVGs) before training. It asks scanpy for the top 4000 genes with the `seurat_v3` flavor, computed on the `counts` layer, and then subsets the AnnData object to the genes flagged in `adata.var['highly_variable']`:

```python
adata.layers["counts"] = adata.X.copy()

sc.pp.highly_variable_genes(
    adata,
    n_top_genes=4000,
    flavor="seurat_v3",
    layer="counts"
)
adata = adata[:, adata.var['highly_variable']].copy()
```

She stores the counts layer first, since the selection call reads from it. The subsetted `adata` is what goes on to resolVI setup and training.